At home, on his Max plan, Devon has a plugin that pushes messages into his Claude Code sessions. At the office, signed in on the company's Team plan, the same arrangement is blocked, and he asks the IT administrator why.

Plugins that push messages into sessions use Claude Code's channels, governed by the Boolean setting `channelsEnabled`. It can be set only in managed settings, which the organization deploys. While it is unset, the account type decides:

- Channels are blocked on claude.ai Team and Enterprise plans and on Anthropic Console accounts with managed settings.
- Channels are allowed on Pro, Max and Ultra plans and on Console accounts without managed settings.

A value of `false` is the same as unset. To allow channels for the organization, the administrator deploys this in `managed-settings.json`:

```json
{
  "channelsEnabled": true
}
```